**Glossary: terms from Anthropic's vulnerability and threat research**

The entries below explain four terms that appear in Anthropic's 2026 cybersecurity articles, each tied to the article in which it is used.

**Coordinated vulnerability disclosure dashboard.** Anthropic's running tally of the vulnerabilities it has found with Claude and then reported to the maintainers of open-source software. The dashboard contains identifier records and a disclosure ledger alongside the count. The article presenting it is dated May 22, 2026.

**CVE-2026-2796.** The identifier of a vulnerability in Firefox. It was one of the vulnerabilities Claude found in that browser. Claude also wrote an exploit for it, and Anthropic's post of March 6, 2026, "Reverse engineering Claude's CVE-2026-2796 exploit", looked closely at how that exploit was written.

**LLM ATT&CK Navigator.** The name attached to an Anthropic analysis published on June 3, 2026. The analysis placed one year of real-world, AI-enabled cyberattacks on the MITRE ATT&CK framework. Its purpose was to show the ways in which threat actors are weaponizing AI. LLM stands for large language model.

**N-day.** A vulnerability that has been disclosed but has not been patched. Anthropic studied this class of flaw in "Measuring LLMs’ impact on N-day exploits", dated June 8, 2026. The question it evaluated was how far large language models can speed up and automate the development of exploits for N-days.